**Q: Our law school clinic set up Anthropic's legal-clinic plugin a while ago, and now one setting is out of date. Do I have to go through the whole setup interview again?**

No. The legal-clinic plugin, in Anthropic's GitHub repository anthropics/claude-for-legal, includes a customize skill for this case. You run it as:

```
/legal-clinic:customize
```

It lets you change one thing in the clinic profile, such as a jurisdiction, a supervision style, a practice-area template or a semester rollover. You don't re-run the whole cold-start interview, which is the plugin's initial setup, and you don't hand-edit YAML. The person running it is usually the professor, though sometimes it is a student.